**A coworker got a "Download your data" button when she closed her personal Claude account. I picked "Start fresh" and don't have one. Is it hidden somewhere?**

It isn't hidden. If "Download your data" doesn't appear on the step after "Start fresh," a download isn't available for your account. The option is usually offered when a Claude Team or Enterprise member closes a personal account without moving work, but not always. Consider this before you go further, because "Start fresh" moves nothing into your organization, and your personal account's data will be deleted per Anthropic's data retention practices. Nothing closes until you confirm, and once you click "Delete account," it can't be undone.